Release engineer Oskar has an agent that talks to three services: an API that takes tokens, a package registry that wants a username and password, and GitHub. He needs to know how each secret will appear on the wire.

In `srt-proxy`, the HTTP proxy of Anthropic Sandbox Runtime, the decider (the process that approves requests) supplies a value in `credential` and names its class in `cred`. The class determines the format.

By default the value goes as `Authorization: Bearer <value>`, which suits the API. A class named in `--basic-credential-class <names...>` goes as `Authorization: Basic <value>` instead, and its value is the base64 of `user:password`. Oskar lists the registry's class in that flag and has the decider supply the encoded value. A value of class `github` for `github.com` goes as HTTP Basic with the user `x-access-token`.